Anyone writing an IAM policy for Claude Platform on AWS must put a namespace prefix on the platform's action names. The pattern is the namespace, a colon, and the action, which gives names such as `aws-external-anthropic:CreateInference` and `aws-external-anthropic:CountTokens`. No second identifier has to be learned for request signing, because SigV4 uses the same value as its service name. That shared value is `aws-external-anthropic`.